A team building a factory maintenance assistant runs one internal MCP server for sensor readings and another for work orders. They had begun sketching a small dispatcher of their own to decrypt incoming calls from Claude and send each to the right server.

MCP tunnels on Claude Platform, in research preview, already include that piece. The proxy is Anthropic's routing component, one of the two containers run inside the customer's network, and it does three jobs:

- It terminates inner TLS, the encrypted session between Anthropic's back end and the proxy.
- It validates that upstream IPs, the addresses of the internal MCP servers, fall within an allowed range.
- It routes each request to an upstream MCP server based on hostname.

Sensor requests and work-order requests are therefore separated by the hostname that each one targets.